"Two PIN Values" is the problem that the Zoom plugin's cobrowse-sdk troubleshooting guide calls the most common Zoom CoBrowse SDK integration mistake. The PIN is the value an agent uses to join a customer's session. In this mistake the UI shows one PIN taken from the backend or session record and a different PIN from the SDK event, and the agent gets `Pin not found` or `Cobrowse code not found`.